**Q: With Tekton's 3D buildings, can you tell where a given beam or detail came from, or do you just have to trust the model?**

You can check it. Clicking any component in a Tekton model shows where that detail came from and why it was placed where it is. Holly Tang and Austin Burgess, who won first place with Tekton at the Claude Opus 4.8 Build Day hackathon, call this an "evidence chain": a link that runs from the source material all the way to the verified model. That traceability fits the uses they built Tekton for, which are academic validation, restoration work and cultural preservation. Their first subjects were Tang Dynasty architecture and the spire of Notre-Dame.